Using his own division's Admin API key with the `read:connectors` scope, Rafael tries to see which connectors a sister division has barred from requests in claude.ai, and gets a 404. That is the expected result on the List Connector Request Blocks endpoint, `GET /v1/organizations/connector_request_blocks`, in the beta Connectors API for Claude Enterprise organizations. Only a `read:compliance_org_data` or `read:org_audit` key created for all of a parent organization's linked organizations can name a child organization in the `organization_id` query parameter. Any other key, Rafael's included, may pass only its own organization's ID, and another organization returns 404. One more rule applies: a key with no organization of its own must always pass `organization_id`. All requests need the header `anthropic-beta: ce-connectors-2026-09-16`.